To save code, the maintainer of a school district's newsletter platform wrote one HTTP helper that stamps identical headers on everything. Calls that ask Claude to edit articles succeed, while calls that manage the organization are turned away.

The two APIs treat the `anthropic-workspace-id` header in opposite ways. A Developer API key scoped to the organization works in several workspaces, so every Claude API request made with it must name one:

```http
anthropic-workspace-id: wrkspc_01AbCdEfGhJkLmNpQrStUvWx
```

The Admin API, which manages an organization, refuses that header, so Admin API requests must leave it out. The helper therefore needs two paths. One adds the workspace header for Claude API calls such as `POST /v1/messages`, where omitting it yields a 400 `invalid_request_error`. The other sends Admin API calls without it.